**Q: A coworker told me to change our computer use tool to `computer_20251124` for Claude Haiku 5.5. We call the Claude API directly. Is that the right version?**

Use `computer_toolset_20260801` instead. That is the replacement for `computer_20250124`, the older computer use tool version, which returns an error on Claude Haiku 5.5. Your coworker may be thinking of Amazon Bedrock, where `computer_20251124` also works with Claude Haiku 5.5 as an additional option.

- `computer_20250124`: returns an error on Claude Haiku 5.5.
- `computer_toolset_20260801`: the replacement to move to.
- `computer_20251124`: also works on Amazon Bedrock.

This is a breaking change from Claude Haiku 4.5, so update the tool declaration when you switch the model.